**What is the `@` doing in `data: "@./vision-example.jpg"`?**

*I inherited a bash script that calls Claude through the `ant` CLI. The source says `type: base64`, yet I see a file path and no encoding step anywhere. Is it broken?*

The script is fine. In the `ant` CLI, the `@` prefix auto-encodes binary files as base64, so the path stands in for the encoded image data. A YAML request passed to `ant messages create` can therefore send a local image like this:

```bash
ant messages create <<'YAML'
model: claude-opus-5-6
max_tokens: 1024
messages:
  - role: user
    content:
      - type: image
        source:
          type: base64
          media_type: image/jpeg
          data: "@./vision-example.jpg"
      - type: text
        text: What is in the above image?
YAML
```

The source keeps `type: base64` and `media_type: image/jpeg`. In Python SDK code, you encode the bytes yourself, for example with `base64.standard_b64encode`.